**Running a local Claude task more often than hourly**

In Claude Code Desktop, the scheduling forms won't accept anything more frequent than once per hour. A shorter cycle, down to 1 minute, is possible only when Claude sets the schedule. The tasks these limits apply to are Desktop scheduled tasks, the kind that run on the user's own machine. Their MCP servers come from both config files and connectors, and each task carries its own configurable setting for permission prompts.